**PRs, comments, and summaries as the output of unattended Claude Code runs**

A PR, a comment, or a summary gives the result of an unattended Claude Code run a defined place to land. Choose that destination before the task starts, and decide who signs off on it as well. The sign-off belongs to a person, who approves the merge, the deploy, or any other action that you can't take back.